Greta, a retired engineer, decided she no longer wanted the saved summaries of her Claude usage. She switched memory off, saw them disappear, and assumed they were gone.

They are only hidden. Claude's monthly recap appears when memory is on, and turning memory off hides stored recaps without deleting them. To remove them, Greta uses "Delete stored reflections" at the bottom of the Reflect page and then selects "Delete." This option works with memory on or off, so she doesn't need to switch memory back on first.

On the web or Claude Desktop, she reaches the page through Settings > Wellbeing and "View" under Reflect, or Settings > Reflect in the older layout. On iOS or Android she taps "Reflect" in Settings. Recaps exist on Free, Pro, Max, and Ultra plans, not Team or Enterprise.